**The bash tool in the Claude API is a client tool**

The bash tool (`bash_20250124`) lets Claude request shell commands through the Claude API. It is a client tool, meaning that execution happens in the developer's application and Claude doesn't run commands itself. When a request to a supported model such as `claude-opus-5-6` includes the tool, Claude replies with a `tool_use` block that names the command to run. The application executes that command in a bash session it owns, then returns the output to Claude in a `tool_result` block.